**Sending a picture or a recording through MCP sampling**

To include a JPEG or a WAV file in a prompt for the client's LLM, a Model Context Protocol (MCP) server encodes it as base64 and places the result in `data`, with the format in `mimeType`. The block's `type` is then `image` or `audio`. Plain words need neither field, because a block of type `text` holds them in `text`. The message below combines all three. It belongs to sampling, which protocol version `2026-07-28` deprecates.

```json
{
  "role": "user",
  "content": [
    { "type": "text", "text": "The message content" },
    { "type": "image", "data": "base64-encoded-image-data", "mimeType": "image/jpeg" },
    { "type": "audio", "data": "base64-encoded-audio-data", "mimeType": "audio/wav" }
  ]
}
```